The Claude Community Ambassadors program, Anthropic's program for people who lead the Claude community in their city, doesn't require a developer title. It does set two expectations for applicants. They should have meaningful experience with Claude Code or Claude Cowork, and they should have a track record of community involvement.